How does a brand-new conversation opt in to cache diagnostics on the Claude API when it has no prior response to cite? It includes the `diagnostics` object anyway and puts a null where the earlier response's `id` would go. The reply to that first request has `diagnostics` equal to `null`, which is expected with nothing to compare. Each following request replaces the null with the `id` of the latest response. The key that holds either the null or the `id` is `previous_message_id`; Python code writes the null as `None`.

```json
"diagnostics": {"previous_message_id": null}
```